Pitch books, investment committee memos, confidential information memoranda (CIMs), valuation packs and industry overviews are among the client-ready materials that one Claude Marketplace product says it can create. These document types appear under the heading "Build presentations" in the listing for Rogo, a finance research platform powered by Claude, which also mentions other client-ready materials beyond those five.